Is there a dedicated beta header for Vaults, Credentials or Deployments in Claude Managed Agents (beta)? There is not. All three fall under the header that also enables Agents and Sessions, `managed-agents-2026-04-01`. A raw HTTP client sends that value in `anthropic-beta`. An Anthropic SDK client gets it without extra code on calls under `client.beta.vaults`, `client.beta.deployments` and `client.beta.deployment_runs`.